Four of Zoom's official GitHub sample repositories are where the Zoom plugin for Claude directs anyone seeking implementation details for its user OAuth example with MySQL: zoom/user-level-oauth-starter, zoom/oauth-sample-app, zoom/server-to-server-oauth-starter-api and zoom/server-to-server-oauth-token. One internal reference accompanies them, the oauth skill's `concepts/oauth-flows.md`. The page holding these links has no code, so the working details must come from those destinations. That page is `user-oauth-mysql.md`, found at `partner-built/zoom-plugin/skills/oauth/examples/` in the anthropics/knowledge-work-plugins repository, where the partner-built plugin helps with planning, building and debugging Zoom integrations.